An error that shows up as soon as you add `fallbacks` to a Claude Messages API request may come from the SDK client that sends it. Look at how that client was created. If its middleware list includes the refusal retry middleware, the two conflict and the request raises an error. Move the request to a client built without middleware. The middleware in question is client-side fallback (beta), which is set once on a client and covers every request that the client sends.